**Do I have to sign up for something to use CoDesign, and where does it actually run?**

No account is needed, according to the CoDesign plugin's listing in the Claude marketplace. The listing handles both points in one line: "Runs on your machine, no account." The list of included items repeats the point about location, since the Codesign component there carries the label "Runs on your computer". By the listing's description, then, CoDesign works on the user's own machine and does not ask the user to create an account.